**Many services share our Idira SWA trust domain. How do I let just one of them call the Claude API?**

Narrow the Workload Identity Federation rule's `match` block. Put the workload's complete SPIFFE ID, as assigned by Idira Secure Workload Access (SWA), in `subject_prefix`, and use `https://api.anthropic.com` as the `audience`:

```json
{
  "name": "swa-prod-my-service-account",
  "issuer_id": "fdis_...",
  "match": {
    "subject_prefix": "spiffe://prod.example.com/k8s-nodegroup/ns/my-namespace/sa/my-service-account",
    "audience": "https://api.anthropic.com"
  },
  "target": {
    "type": "service_account",
    "service_account_id": "svac_..."
  },
  "workspace_id": "wrkspc_...",
  "oauth_scope": "workspace:developer",
  "token_lifetime_seconds": 600
}
```

The remaining fields in this example name the rule, point to the federation issuer, select the Anthropic service account and workspace, and set the `workspace:developer` scope with a token lifetime of 600 seconds.